`lib/` and `config/` hold the shared code and the configuration of `enterprise-devops`, the advanced Claude Code plugin example in the plugin-structure skill of Anthropic's plugin-dev plugin. Inside `lib/`, core covers logging, config and auth; integrations connect to external services, with Datadog for metrics, PagerDuty for alerts and Slack for notifications; and utils provides retry and validation helpers. Inside `config/`, `environments/` has per-environment settings and `templates/` has reusable deployment templates.